**Inline version negotiation in MCP**

Inline version negotiation replaces handshake-based negotiation in SEP-2575, the Model Context Protocol (MCP) proposal created 2025-06-18. It proceeds in four steps:

1. The client sends a request with its preferred version in the `MCP-Protocol-Version` header and the `io.modelcontextprotocol/protocolVersion` `_meta` field.
2. A server that supports the version processes the request normally.
3. A server that does not returns an `UnsupportedProtocolVersionError` containing its `supported` versions.
4. The client selects a mutually supported version from that list and retries.

The SEP is Final and historical, and the current MCP specification is authoritative.